# Questions and answers: the limits of `ok: false` in Claude Code prompt hooks

In a prompt hook (`type: "prompt"`), a Claude model reviews a Claude Code event and returns JSON. A reply of `ok: false` with a `reason` is its way of objecting, and each event treats the objection in its own way.

**My `PostToolUse` hook ends the turn. Can Claude fix the problem instead?**
Yes. Ending the turn with a warning line in the chat is only the default. Add `continueOnBlock: true` to the hook, and Claude receives the reason while the turn continues.

**What happens when a `UserPromptSubmit` hook objects?**
The turn ends and the reason is displayed as a warning line. `UserPromptExpansion` and `PostToolBatch` act the same way. All three end the turn on `decision: "block"` no matter what `continue` is set to.

**Can a prompt hook refuse a permission request?**
No. `PermissionRequest` accepts prompt hooks, but `ok: false` does not deny anything there. A command hook, which runs a shell command, can deny the approval by returning `hookSpecificOutput.decision.behavior: "deny"`.

**Can a prompt hook return `retry` after a denial?**
It cannot. `PermissionDenied` reads only `hookSpecificOutput.retry`, a field that neither prompt hooks nor agent hooks are able to set. An `ok: false` reply is also meaningless on this event, since the denial has already taken place. Return `retry` from a command hook.

**What should I use when a verdict and a reason are not enough?**
Write a command hook and use the decision control fields defined for that particular event. This option gives finer control on any event.